**How long does a sandbox container live?**

*Self-hosted Claude Managed Agents on Docker Compose. I want to catch the container that runs my agent's tools while it's up. How much time do I get, and does the session break once it exits?*

You get the turn itself plus about a minute, because a sandbox container exits roughly one minute after a turn ends. The session carries on: its next message starts a new container. To see the running sandbox containers, use:

```bash
docker ps --filter label=cma-server.sandbox
```

When that list comes back empty, ask the agent to run `hostname` again, and repeat the `docker ps` command in your other terminal while the agent is replying.